Handing a Go client its default options by hand can create a two-credential conflict in the Anthropic Go SDK v2. Any Claude API credential that those defaults pick up from the environment is then treated as passed by you. Add `option.WithAuthToken` or another credential option, and all requests from the client fail. Leave out the result of `anthropic.DefaultClientOptions()`, since `anthropic.NewClient` applies it on its own:

```go
client := anthropic.NewClient(option.WithAuthToken(token))
```